A developer of a travel itinerary assistant drafts a handler that expects a ban notice from Anthropic to include the reason and end date. The handler needs a different design.

User profile events from organization webhooks (beta, Claude API) carry IDs only, without the action or the profile:

```json
{
  "type": "event",
  "id": "whe_4f2a9c1e7b3d5a8f0e6c2b9d1a7f3e5c",
  "created_at": "2026-10-15T17:02:41Z",
  "data": {
    "type": "user_profile.enforcement_action_opened",
    "id": "uprof_011CZkZCu8hGbp5mYRQgUmz9",
    "enforcement_action_id": "enac_011CZkZEq4TnWb7xLfRgPm2v",
    "organization_id": "org_011CZkZBj9RsYd3wNcHvKq6t"
  }
}
```

The outer `type` is `"event"`, and the specific event type sits in `data.type`. `data.id` identifies the profile, while `data.enforcement_action_id` identifies the action and starts with `enac_`. For the reason and expiry, the handler retrieves the profile with `GET /v1/user_profiles/{id}`, using `data.id`.

Anthropic doesn't send these events because delivery isn't live, so the developer builds against this format.